# Token accounting: how one letter became 31 output tokens

A multiple-choice question sent to `claude-opus-5-6` through the Claude Messages API, with a system prompt asking for only the letter, can return these fields:

```json
{
  "content": [
    {"type": "thinking", "thinking": "", "signature": "EosnCkYICxIMMb3LzNrMu..."},
    {"type": "text", "text": "C"}
  ],
  "stop_reason": "end_turn",
  "usage": {"input_tokens": 95, "output_tokens": 31}
}
```

The visible reply is a single character, yet `output_tokens` reads 31. The count includes thinking, which `claude-opus-5-6` has on by default. A blank `thinking` string shows only that the request asked for no summary of the thinking. The thinking is billed as output regardless, and lowering the effort level reduces how many tokens it uses.

Thinking also draws on the response limit. That is why this request set `max_tokens=1024`, while the same question on Claude Opus 4.5 with a prefill (a developer-written final `assistant` message, here `The answer is (`) gets by with `max_tokens=1`. The limit is spelled `maxTokens` in the Java and PHP SDKs and `MaxTokens` in C# and Go. The system prompt told Claude to work the problem out in its thinking and give the letter alone, so no explanation reached the `text` block.

The two-block shape isn't fixed. On an easy question, `claude-opus-5-6` might skip thinking and send a lone `text` block. The letter is therefore second in one response and first in another, and code should look for the block whose `type` is `text`.

Not every model thinks unprompted. For a Claude 4.6 or later model with thinking off by default, a request uses thinking by including `thinking: {"type": "adaptive"}`.